**Q: I'm adding logging for desktop actions. Which fields tell me that a call belongs to computer use, and which action it is?**

Read two fields on each `tool_use` block. With `computer_toolset_20260801`, `"toolset_name": "computer"` identifies the computer use toolset, and `name` holds the member tool, meaning the specific action:

```json
{
  "type": "tool_use",
  "id": "toolu_017nJn3RgSCkTMwuZDb4uUov",
  "name": "screenshot",
  "toolset_name": "computer",
  "input": {}
}
```

Have your logger loop over the whole `content` array. One turn often holds several of these blocks, for example a `left_click` followed by a `screenshot`, and that grouping is called a batch action. Your application runs the calls in order and sends back one `tool_result` block per `tool_use` block.